Efua Perera runs her organization on Claude Platform on AWS and is about to attach the company's own encryption key to a Workspace. A friend at another company told her to add an extra validation value to the key policy, and she is hunting for it. For organizations that are not on Claude Platform on AWS, the required configuration of a customer-managed encryption key (CMEK) does include a separate value used during key validation. On Claude Platform on AWS that separate value does not exist. Her organization's own key is validated at attach time against the Workspace's own `compartment_id`, the encryption compartment identifier in the `BetaWorkspace` object from the beta Create Workspace endpoint (`POST /v1/organizations/workspaces`). If her key policy uses the compartment condition, the order matters: add `compartment_id` to the policy first, then attach the key.